The `thinking` field of a thinking block in a Claude API response holds the readable text that goes with Claude's reasoning, and it can be an empty string. This can happen under any value of the `display` setting, which controls what thinking text is returned, and not only under `"omitted"`. An empty `thinking` field doesn't invalidate the block: the block remains valid provided that it has a signature, the encrypted form of the full thinking.